# Tracing Sessions API requests

Managed Agents sessions are created and driven through the Sessions API, and the Claude API emits an OpenTelemetry span named `anthropic.sessions.<method>` for each authenticated request to one of its endpoints. The Anthropic SDK emits a span of the same name. The SDK's has the kind `CLIENT`, and its parent is the application's current span at the time of the call, or none if no span is current. The API's has the kind `SERVER` and no children. Its parent is the span in the `traceparent` header, which is the SDK span for SDK requests, and it has no parent when the header is missing.

Six spans cover the session as a whole, and three cover its events:

| Span | Endpoint |
| --- | --- |
| `anthropic.sessions.create` | `POST /v1/sessions` |
| `anthropic.sessions.list` | `GET /v1/sessions` |
| `anthropic.sessions.retrieve` | `GET /v1/sessions/{session_id}` |
| `anthropic.sessions.update` | `POST /v1/sessions/{session_id}` |
| `anthropic.sessions.delete` | `DELETE /v1/sessions/{session_id}` |
| `anthropic.sessions.archive` | `POST /v1/sessions/{session_id}/archive` |
| `anthropic.sessions.events.send` | `POST /v1/sessions/{session_id}/events` |
| `anthropic.sessions.events.list` | `GET /v1/sessions/{session_id}/events` |
| `anthropic.sessions.events.stream` | `GET /v1/sessions/{session_id}/events/stream` |

Span names omit `beta`, so `client.beta.sessions.events.send()` in Python produces `anthropic.sessions.events.send`.

Not every one of these spans comes from application code. When someone sends a message in the Claude Console, or a scheduled deployment starts a session, the platform sends the request on the user's behalf. Such a request also has an `anthropic.sessions.<method>` span, in a new trace of its own.